Every few weeks Hana, a vendor manager at a hotel group, assesses another supplier with Claude. Each time she points it at her scoring framework again and pastes the same standing directions from a note on her desktop.

A project removes that repetition. In Claude Cowork, a vendor risk review starts from a working folder on the computer, which holds the vendor's SOC 2 report, questionnaire responses, DPA and MSA along with the company's risk framework. Claude gets access to it in the Claude desktop app. Someone who runs vendor reviews regularly can create a project from that folder so that the framework, instructions and memory stay attached. Hana creates the project from her review folder, and those three things remain with it for her later reviews.